**Q: Surely I can set `allowManagedModsOnly` to `false` in my project settings to get my Claude Code mods back?**

No. The `sec-default` plugin reads this option, which limits mods to the organization's and built-in ones, only from managed settings, through `$.settings.read({ source: "policy" })`. The same entry in a person's, a project's or a `--settings` file neither turns it on nor off.

A host that starts Claude Code with `--managed-settings` can turn it on there but cannot turn it off. An administrator's own value under the current id, `cc-plugin-sec-default@builtin`, stands over the host's, `false` included. The host's whole document is left out where an administrator's managed settings apply and do not set `parentSettingsBehavior` to `"merge"`.